`getVideoHelper()` and `getAudioHelper()` are the entry points for camera and audio features in the Zoom Video SDK for Windows. Both are called on the root SDK object, `sdk`. The video helper starts, stops, switches and lists cameras. The audio helper starts audio, mutes or unmutes a user, and lists microphones and speakers.

```cpp
sdk->getVideoHelper()->startVideo()
sdk->getVideoHelper()->stopVideo()
sdk->getVideoHelper()->switchCamera(deviceId)
sdk->getVideoHelper()->getCameraList()

sdk->getAudioHelper()->startAudio()
sdk->getAudioHelper()->muteAudio(user)
sdk->getAudioHelper()->unmuteAudio(user)
sdk->getAudioHelper()->getMicList()
sdk->getAudioHelper()->getSpeakerList()
```